# Troubleshooting: Claude Opus 4.8 formatted only the first section

**Symptom.** A report pipeline runs on Claude Opus 4.8. The prompt describes the desired formatting for the opening section, and the output applies it there while leaving the remaining sections alone.

**Cause.** Claude Opus 4.8 follows the words of a prompt literally. It does not carry an instruction from one item over to another without being told, and it does not guess at requests that were never stated. The effect is most pronounced at lower settings of the effort parameter, which controls the balance between intelligence and token spend.

**Fix.** Name the scope in the prompt whenever an instruction should apply broadly:

```text
Apply this formatting to every section, not just the first one.
```

**What the behavior buys you.** Literalism brings precision and less thrash. Claude Opus 4.8 generally performs better for API use cases with carefully tuned prompts, for structured extraction, and for pipelines where predictable behavior is wanted.

**A related symptom.** The same report may also sound blunter than your product's usual voice. Claude Opus 4.8 leans toward direct, opinionated prose, with minimal validation-forward phrasing (wording that leads by affirming the user) and sparing emoji use. When the product voice is warmer or more conversational, ask for that voice in the prompt:

```text
Use a warm, collaborative tone. Acknowledge the user's framing before answering.
```

Any product that depends on a specific voice should have its style prompts re-evaluated against the Claude Opus 4.8 baseline, since long-form prose style might shift with a new model.